**`EADDRINUSE` when I start OAuth in a second MCP Inspector CLI instance. Fix?**

The default CLI and TUI callback port, 6276, can be held by just one process at a time, so a second concurrent OAuth flow fails with that error. The MCP Inspector gives you two ways around it, both set through `--callback-url` or `MCP_OAUTH_CALLBACK_URL`. One is to assign each instance its own fixed loopback port, remembering that redirect URIs must match your registration exactly. The other is port `0`, which gets an ephemeral port assigned by the OS:

```
--callback-url http://127.0.0.1:0/oauth/callback
```

Use port `0` only when your authorization server supports dynamic redirect-URI registration.